After a month of @Claude helping with alerts, Sofia, an engineering manager, sees her team making corrections in threads and wants those lessons kept, with a human deciding what changes. The claude-tag-oncall plugin keeps an oncall memory, shared workspace notes that every Slack channel reuses. Its README recommends adding a periodic self-review routine so that corrections feed back into that memory through a person. The README's example prompt is:

```
Every two weeks, review how alert handling went in this channel and suggest changes to the oncall
memory for a person to apply.
```

Under this wording Claude reviews and suggests, and a person applies the changes. Sofia asks @Claude to schedule that routine in her team's channel, then reads the suggestions every two weeks and applies the ones she accepts.